Claude in Chrome, when used from Claude Code in VS Code, was changed in version 2.1.296 (October 9, 2026) to ask before browser actions in every session. That includes a session connected with `@browser`, and it matches what the terminal does. Allowing a site for the session stops the repeated asks.